**A newly created folder with glob characters counts only later**

Suppose a folder named `[WIP] project` is created after a sandboxed command has been wrapped. A rule that names it is not yet read as that path; it starts to count with the next command, and on Windows only after the next `initialize()`. The delay follows from when the disk is inspected: at wrap time, or at `initialize()` on Windows. That inspection is how Anthropic Sandbox Runtime (srt) decides whether an entry with glob characters is also a real path.